**Q: I'd like a few small practice projects for tool use with the Claude API in Python. What would be sensible starter tools?**

The Claude Academy course "Building with the Claude API" implements three tool functions, meaning Python functions that Claude can call when it needs additional data to help users:

1. Getting the current date and time
2. Adding a duration to a date
3. Setting reminders

The course begins with the first one, a function called `get_current_datetime` that accepts a date format parameter so that Claude can request the time in different formats. Between them, the three cover both purposes of tool functions: supplying real-time information, as the date/time tool does, and performing actions, as the reminder tool does.